Giorgos is porting a set of school attendance reports from BigQuery to PostgreSQL and wants to know which everyday expressions he can leave alone and which need editing.

The SQL dialect reference in the data-context-extractor skill, part of the data plugin in Anthropic's knowledge-work-plugins repository, compares common patterns across BigQuery, Snowflake, PostgreSQL and Databricks. Two differ on PostgreSQL:

```sql
-- BigQuery, Snowflake, Databricks
CURRENT_DATE()
CURRENT_TIMESTAMP()
-- PostgreSQL
CURRENT_DATE
NOW()
```

So Giorgos removes the parentheses from the current date and writes `NOW()` for the current timestamp. The other four patterns are the same in all four dialects: `CONCAT()` or `||` for string concatenation (joining pieces of text), `COALESCE()`, `CASE WHEN` and `COUNT(DISTINCT x)`. Those parts of his reports can stay as written.